A pharmacy-shelf restocking agent refreshes the stock table inside its first message on every turn. Its developer is evaluating Claude Sonnet 5.6 and Claude Opus 5.6 and hopes that her account might be exempt from rules about unchanged history.

No account is exempt on those models. The preserved-thinking prefix check asks whether the conversation before a replayed thinking block, which carries earlier reasoning, is still the same. Claude Opus 5.6 and Claude Sonnet 5.6 are checked on every account, as Claude Fable 5.2 and Claude Mythos 5.2 are. For the two 5.6 models this has not yet been observed directly, so a test with an edited history is worth running before launch.

Overwriting the stock table is the kind of edit that the check detects. Sending each refreshed table as a new message at the end leaves earlier content, and the thinking blocks after it, intact.